**EFS ZDR (beta)**

Enterprise Frontier Safeguards zero data retention, written EFS ZDR, is one of Anthropic's data handling arrangements for the Claude API, and it is in beta. Its rollout affects how the short form "ZDR" should be read. For as long as EFS ZDR is rolling out, any mention of "ZDR" in Anthropic's documentation outside the Enterprise Frontier Safeguards guide refers to legacy zero data retention (Legacy ZDR), a separate arrangement.